**Getting usage or cost in time buckets**

Organization cost in time buckets lives at GET /v1/organizations/analytics/cost_report, and usage in time buckets lives at GET /v1/organizations/analytics/usage_report. Their result types, `BetaAnalyticsCostReportTimeBucketsReportPageCursor` and `BetaAnalyticsUsageReportTimeBucketsReportPageCursor`, both contain "TimeBuckets". The Anthropic TypeScript SDK turns the underscored paths into camel case, so the beta methods to call are `costReport.list` and `usageReport.list` on `client.beta.organization.analytics`.

```ts
// GET /v1/organizations/analytics/cost_report
client.beta.organization.analytics.costReport.list({ ...params })
// GET /v1/organizations/analytics/usage_report
client.beta.organization.analytics.usageReport.list({ ...params })
```